**Fallback list option: order, length and pricing**

Every Claude SDK with the beta client-side refusal fallback middleware accepts a fallback list, and none supplies a default. Its entries have the shape of an entry in the API's `fallbacks` parameter and are attempted in sequence after a refusal. An empty list disables the middleware. No limit applies to the list's length, and any model may appear, although a model outside the permitted fallback models replies at its normal price and earns no credit.